**Progress tracking in the Model Context Protocol**

Progress tracking is an optional feature of the Model Context Protocol (MCP), specification version 2026-07-28. It is meant for long-running operations and works through notification messages. After a client has issued a request, the server MAY send progress notifications that report the status of that request. The specification uses MAY, so sending these notifications is permitted but not required of the server.